**Why connector restrictions follow a member from web to desktop to Cowork**

A Custom-role member of a Claude Enterprise organization meets the same connector limits in Claude on the web, Claude on desktop, and Claude Cowork in the cloud or on desktop. On each, a blocked connector is hidden, a blocked tool shows grayed out, and the personal approval menu goes no further than the organization policy and role grants permit. The consistency comes from enforcement on Anthropic's servers, which covers any Claude surface sending connector traffic through Anthropic. These limits are the custom role's connector permissions.